A university IT developer builds a departmental chargeback report. His request groups by a label he typed as `department`, and rows come back, but his code finds nothing when it looks up `department` in each row.

Stored spelling is a likely cause. In project tag reports from the Usage and Cost Analytics API (beta, header `analytics-usage-cost-2026-08-24`), a tag has a key and a value. Keys in a report request aren't case-sensitive, so this grouping also matches a key stored as `Department`:

```
group_by[]=tags.claude_project[department]
```

Rows show the key as it's stored, which can differ from the spelling sent, so the code has to read each row with the stored key. An Enterprise Admin API key with the `read:project_tags` scope can list tag keys as they're stored. Values behave differently: they are case-sensitive in a request, so `Physics` and `physics` aren't the same value.